**Q: I assumed `latency_s` from the eval runner scaffold was the total time a request took, retries and all. I'm chasing tail latency in a Claude app that retries on errors. Is that assumption safe?**

No. The runner scaffold's `latency_s` field leaves out two things: the time spent waiting between retries, and the failed attempts themselves. A task that failed, waited and then succeeded shows a `latency_s` without that lost time. Since your app retries and you care about the slow tail (the slowest fraction of tasks), retries may be part of what you are trying to fix. Record retry waits and failed attempts separately, alongside `latency_s`, so the tail you analyze includes them.